Clients of a Zoom integration should receive only short-lived tokens, while the credentials themselves stay stored on the server side. That split between server and client is one of the credential checks to confirm before deep debugging, according to the preflight runbook of the `general` skill in the partner-built Zoom plugin for Claude, published in the anthropics/knowledge-work-plugins repository on GitHub.